The built-in model list is what the Claude add-in uses on Bedrock direct (calling Amazon Bedrock directly), Vertex AI direct (calling Google Cloud Vertex AI directly), and LLM gateways set to `gateway_api_format: bedrock` or `vertex`. Claude for Outlook therefore shows its model menu on these connections. If the selected model fails, the user chooses another model in that menu.